# Code review: a TypeScript check hook for Claude Code

**Submitted change.** The author wants a script to run after Claude Code changes any `.ts` file, using a `PostToolUse` hook whose `matcher` is `Edit|Write` and whose only handler is this one:

```json
{ "type": "command", "if": "Edit(*.ts)", "command": "\"$CLAUDE_PROJECT_DIR\"/.claude/hooks/check-ts.sh" }
```

**Comment 1: `Write` calls are missed.** The pipe in the matcher is fine, since alternation is supported at that level. The `if` field, however, filters on tool name and arguments together in permission rule syntax, and this value names only `Edit`. Give each tool a handler with its own `if`:

```json
{
  "hooks": {
    "PostToolUse": [
      {
        "matcher": "Edit|Write",
        "hooks": [
          { "type": "command", "if": "Edit(*.ts)", "command": "\"$CLAUDE_PROJECT_DIR\"/.claude/hooks/check-ts.sh" },
          { "type": "command", "if": "Write(*.ts)", "command": "\"$CLAUDE_PROJECT_DIR\"/.claude/hooks/check-ts.sh" }
        ]
      }
    ]
  }
}
```

**Comment 2: the parentheses mean different things per tool.** Here `*.ts` is tested against the file path, as it is for `Read` and `NotebookEdit`. With `Grep` or `Glob` it would be tested against the call's `pattern` argument, and with `Bash`, `PowerShell` or `Monitor` against the command. If the check is later extended to some other tool, write that tool's full name alone and examine the input in the script.

**Comment 3: location.** The draft sits in `.claude/settings.local.json`, which covers this project but isn't shareable. Move it to `.claude/settings.json` so that it can be committed for the team. The user-level `~/.claude/settings.json` would be wrong as well, because it applies to all of the author's projects and stays on one machine.